**What Claude needs in order to sort search results**

To rank retrieved documents, Claude is given two inputs and a single job. The inputs are the question the user asked and every document that appears relevant to it. The job is to send back the best matches, most relevant first. Those pieces, written clearly and specifically, make up the re-ranking prompt that Claude Academy's "Claude with Amazon Bedrock" course uses after merging vector and BM25 search results.